To fit a long fantasy series into its requests, a continuity checker for novelists chops manuscripts into pieces under 200k tokens and stitches the findings together afterward. The splitter dates from Claude Opus 4.5, and contradictions that span two pieces slip past it.

Claude Opus 5.6 has a larger context window, the amount of tokens that a request has to fit in. It is 1M tokens, up from 200k on Claude Opus 4.5 and Claude Opus 4.1, and no beta header is required. The developer sets the model to `claude-opus-5-6` and raises the splitter's threshold, so that far more of the series goes into one request.

Sizing needs one adjustment: the same text can take up to about 35 percent more tokens on Claude Opus 5.6 than on those models, so manuscripts should be measured with token counting.